**I run the books for a small import business and I'm new to all this. A colleague said the Airwallex AgentOS plugin for Claude is basically just for checking balances. Is that all it does?**

No, a cash check is only one of three example tasks that the Airwallex AgentOS listing in the Claude plugin marketplace names. The first is setting up invoices from a PO, meaning a purchase order. The second is onboarding suppliers from invoices. The third, the one your colleague had in mind, is checking your current cash position across currencies. The listing introduces all three with "e.g.", as examples of orchestrating actions across your Airwallex account in plain language.